The `download` method of `$client->beta->files` takes a file ID and returns the content of that Managed Agents session file. With the Claude PHP SDK, the ID can be taken from a prior listing of the session's files, for example `$files->data[0]->id` for the first entry. PHP's `file_put_contents` then writes the content to disk. The method is in the SDK's beta namespace.

```php
$content = $client->beta->files->download($files->data[0]->id);
file_put_contents('output.txt', $content);
```